**What do I need in place before trying async tools in Claude Managed Agents? I already have an agent that lists a couple of subagents.**

Async tools, which let an agent keep working while its tool calls run, have four prerequisites in the Managed Agents beta (header `managed-agents-2026-04-01`):

1. A configured agent running on a model that supports async tools.
2. A supported model on every predefined agent that your agent lists for subagents or workflows.
3. An agent environment.
4. The latest release of the SDK or the CLI.

The second item matters in your case. Checking the main agent's model isn't enough, so look at the model of each predefined agent behind those subagents too. If your SDK was installed a while ago, upgrade it first.